**Direct API management of memory stores**

The memory store API in Claude Managed Agents lets you manage a store yourself, without going through the agent. A memory store is a beta, workspace-scoped collection of text documents, and each memory in it is addressed by a path. Direct management serves three purposes: building review workflows, correcting bad memories, and seeding stores before any session runs. Memory store calls use the `agent-memory-2026-07-22` beta header, except on Amazon Bedrock, where they use `managed-agents-2026-04-01`.